Protocol code can run a message too early when nothing checks the state, when the check comes only after the body has been parsed, or when transition messages are accepted in a forbidden order or repeated where the transition is permitted only once. These three patterns are named missing state guard, parse before state check, and out-of-order and repeated transitions. They are the shapes that step 4 of the early reachability audit looks for, in the attack-surface-analysis skill of the Claude Security plugin for Claude Code.